**Q: Bad arguments to an MCP tool: protocol error or tool error?**

Tool error, according to SEP-1303, a Final proposal for the Model Context Protocol (MCP) created 2025-08-05. It proposes reporting a failed validation of tool input as a Tool Execution Error (a tool result marked `isError: true`) instead of a Protocol Error (a standard JSON-RPC error).

The reason is visibility. A Tool Execution Error puts the validation feedback into the language model's context window, so the model can fix its own arguments and complete the task without a person stepping in. SEP-1303 is a historical record of the accepted design, so confirm the binding requirements against the current MCP specification and its changelog.